**Spotting URLs that break the format**

Each of these addresses breaks a format rule for agent-identity access in Claude Managed Agents:

- `https://mcp.example.com:8443/mcp` leaves the default port.
- `https://ops:secret@mcp.example.com/mcp` includes a username and password.
- `https://mcp.example.com./mcp` ends its hostname with a dot.

A hostname that isn't public or isn't ASCII is ruled out as well, and so is any URL that targets an MCP tunnel. These rules govern `mcp_server_url` on a `wag` credential, the vault entry for workload authorization grants, which are in beta.